Three free runs, given once and not renewed, are what a Pro, Max, or Ultra account gets before deep cloud code reviews in Claude Code begin to bill as usage credits. On Team and Enterprise plans the free count is zero, and the organization pays for each review. A plan's included usage doesn't cover these reviews on any plan. These terms belong to ultrareview, the premium feature run as `/code-review ultra`, which is in research preview with pricing that can still change.